Marta, a head of research, is writing usage notes for her analysts. She needs to say what happens when someone asks Claude to refresh a financial model but forgets to name the company.

The `model-update` slash command, part of the equity-research plugin in Anthropic's GitHub repository anthropics/financial-services, addresses both cases in its instructions:

```
If a ticker is provided, use it. Otherwise ask the user which model to update and what changed.
```

A ticker is the command's argument, shown by the hint `[company ticker]`. When an analyst supplies one, Claude is told to use it. With no ticker, Claude is told to ask two things: which model to update, and what changed. Marta's note can therefore say that leaving out the ticker leads to those two questions, and analysts should have both answers ready.